A voice-agent toolkit counts a restaurant-booking company among its clients. That company uses Claude in its back office and also offers it to thousands of restaurants through its own app, and it asks for one approval to cover everything.

The onboarding steps for Enterprise Frontier Safeguards (EFS) on Claude Platform can't do that. When a platform's customer serves Claude to their own customers, onboarding can give EFS only to that customer's internal use. If the booking company is eligible and wants EFS, the toolkit's developer has it say which requests are internal, for example by agreeing on how back-office calls are identified. Coverage for the restaurants is a separate question that onboarding doesn't answer: to ask about EFS for a customer's own customers, the toolkit vendor contacts its Anthropic account team.